A podcast producer on a Pro plan wants three behaviors from Claude in her Google inbox: label guest pitches freely, ask before sending, and never mark anything as spam. So far she has repeated those wishes in every chat.

The Gmail connector's **Tool permissions** are the place to look. She goes to her connectors at claude.ai/customize/connectors/yours, selects **Gmail**, and finds **Tool permissions**. The choices work this way:

- **Needs approval** is where tools that make changes start.
- **Always allow** lets Claude use that tool without asking until she selects **Needs approval** again.
- **Blocked** turns the tool off.

**Needs approval** alone may not produce a prompt. In the **Auto** permission mode, Claude can use such a tool without asking unless an automated check flags the action as risky, so she should also select **Manual** if her message box has **Permission mode**.